**No handler and no `tool_result`: why code execution needs neither**

A developer who lets Claude run Python through the Messages API might look for the place to write a handler or to return a `tool_result`. Neither exists for this tool. The work happens on Anthropic's infrastructure, in a container where Claude's code runs, so the application has nothing to execute and no result to send back. A tool that runs on Anthropic's infrastructure in this way is called a server tool, and code execution is one.